Reviewing a GitHub pull request, working on its fixes and approving it under a team's policy are jobs that Anthropic splits among three agents, named Code Review, PR Steward and Claude Approvals. Approval covers only the pull requests that the policy allows, and the agents handle code whether a human or a coding agent wrote it. Together they make up Claude Ship. Because it relies on AI, Anthropic cautions that bugs, security vulnerabilities and other issues may get past it.